A credit analyst needs to know whether a borrower's cash, debt and net income rose or fell compared with last year, and he assumes that means downloading two annual reports.

Usually one is enough. In the `edgartools` Python package, XBRL financial statements come from the `financials` attribute of a filing object, or from `company.get_financials()` for the latest annual figures:

```python
from edgar import Company

company = Company("NVDA")
tenk = company.get_filings(form="10-K").latest().obj()
financials = tenk.financials

income = financials.income_statement()
balance = financials.balance_sheet()
cashflow = financials.cashflow_statement()
```

These calls return pandas-friendly tabular objects, with typical fields such as net income, cash and equivalents, and total debt. The same statement usually carries the prior period's column, and the `edgartools-sec-data` skill in anthropics/cwc-workshops says to use that column for year-over-year comparisons instead of fetching another filing.